Order matters when a Go program hands a function's output back to Claude: the assistant turn that asked for the tool enters the history first, and the user turn with the results follows. With the Anthropic Go SDK the sequence looks like this:

```go
messages = append(messages, message.ToParam())
toolResults := []anthropic.ContentBlockParamUnion{}

// for each tool use block in message.Content:
b, err := json.Marshal(response)
if err != nil {
	panic(err)
}
toolResults = append(toolResults, anthropic.NewToolResultBlock(block.ID, string(b), false))

// after all blocks are handled:
messages = append(messages, anthropic.NewUserMessage(toolResults...))
```

Each serialized output reaches the Claude API inside a block made by `anthropic.NewToolResultBlock`.